A first-year seventh-grade English teacher has been told she will receive one planning document for adapting her lesson to three levels, and she wants to know what it will contain. The `k12-lesson-differentiation` skill, in Anthropic's GitHub repository anthropics/k12-teacher-skills, fixes the order in its ELA reference file. The teacher plan (`id: teacher_plan`) opens with a header giving the standard verbatim, the grade, the strand (RL, RI, W, SL or L), the duration, the curriculum and the learner needs. Learning Objective, Differentiation Overview, Tier Design, Formative Check, Anchor Activity and Flexible Grouping follow in that sequence. Two sections titled "Why this works" come next, and each explains one specific tier design choice with its reasoning. Next Steps closes the plan. All levels share this single document, which is capped at 3 pages.